A fitness startup runs live classes inside its own app with Zoom's Video SDK. Its developer reuses streaming code that worked for ordinary Zoom meetings, and now signature validation fails for every class.

The RTMS troubleshooting guide in the partner-built Zoom plugin (Anthropic's knowledge-work-plugins repository) names two causes for Zoom RTMS with Video SDK sessions: using the OAuth Client ID/Secret instead of the SDK Key/Secret, or using `meeting_uuid` instead of `session_id`. Video SDK apps put the SDK Key in `clientId` and the SDK Secret in `clientSecret`. Their webhook payloads contain `session_id`, not `meeting_uuid`, and the HMAC signature must be built from it:

```
HMAC-SHA256(sdkSecret, "sdkKey,sessionId,streamId")
```

She therefore swaps in the SDK credentials, reads `session_id` from the payload, and signs the comma-joined key, session ID and stream ID with the SDK Secret.